A Helm install name such as `mcp-tunnel-3` meets both rules for adding another Claude Enterprise MCP tunnel stack beside one named `mcp-tunnel`. It differs from the existing name, which matters because reusing that name can replace the running stack. It also keeps the text `mcp-tunnel`. A release name without that text makes the Deployment, Secret, and Job names start with `<release-name>-mcp-tunnel`, and the documented commands then don't find them.